**`plan` mode and critical-path removals in Claude Code**

`plan` is the Claude Code permission mode for exploring a codebase before changing it. For a critical-path removal, a dangerous delete such as `rm -rf ~`, its default is to ask for your approval. One exception applies when two conditions both hold: the classifier (the model that reviews actions in `auto` mode) is reviewing commands during planning, and no bypass permissions are available. In that case Claude Code treats the removal the way `auto` mode would.